A tool execution that gets compromised can connect to any external host when nothing restricts what leaves the sandbox. In a self-hosted environment for Claude Managed Agents, currently in beta, the defense lives in the developer's VPC and firewall configuration, since those rules define what the sandbox can reach. Work out which endpoints the agent's tools need, and permit outbound connections to those alone. These rules are the sandbox's network egress controls, and setting them is the developer's job.